**The implicit `workspace_user` role of service accounts**

`workspace_user` in the default workspace is a role that every service account in a Claude Console organization holds implicitly. A service account is a non-human member for CI jobs and backend services, and it gets this membership with no grant. Explicit roles elsewhere, such as `workspace_developer` in a team workspace, are added on top of it. In a Claude Cookbook run of the Admin API, an account given one explicit role listed two memberships: an implicit `workspace_user` in Default and an explicit `workspace_developer` in the team workspace.